`claude-opus-5-6` and `claude-opus-5-5` are the two replacements that Anthropic named on November 23, 2026 for the deprecated Claude Opus 4.5, and the notice ranked them. Claude Opus 5.6 was the default recommendation. Claude Opus 5.5 was the alternative for organizations unable to meet the data retention requirement of Claude Opus 5.6. The Claude Opus 5.6 migration guide lists what to change, and most of those changes also apply to Claude Opus 5.5. The differences between the two models are described in "What's new in Claude Opus 5.6."